`token expired`, when it appears immediately, has its own entry among the failure diagnostics of the Video SDK Token Contract Test Spec, a reference file in the partner-built Zoom plugin for Claude. For a Zoom Video SDK token that is reported expired right away, the spec names two things to check: server clock drift, and the configuration of the TTL (time to live, the token's lifetime).